`client.beta` is the place in the Anthropic Python SDK where Claude Managed Agents, a beta feature, has its calls. The client itself comes from `from anthropic import Anthropic` and `client = Anthropic()`. Under it, `agents` handles the model, system prompt and tools, `environments` handles where sessions run, `sessions` handles running agent instances, and `sessions.events` handles the messages between the application and the agent.

```python
from anthropic import Anthropic

client = Anthropic()

client.beta.agents           # .create(...)
client.beta.environments     # .create(...)
client.beta.sessions         # .create(...)
client.beta.sessions.events  # .stream(...) and .send(...)
```